**Can middleware be attached per request in the Ruby SDK?**

*My proxy reads `x-api-key`, and I'm on `Anthropic::AWSClient`. I can't find a client-level place for the header fix.*

There isn't one on that class. The Ruby SDK for Claude API version `2026-10-21` sends the key as `Authorization: Bearer <key>`, and a middleware can move it back:

```ruby
send_x_api_key = lambda do |req, nxt|
  next nxt.call(req) unless req.headers["authorization"] == "Bearer #{api_key}"
  nxt.call(req.with(headers: {**req.headers.except("authorization"), "x-api-key" => api_key}))
end
```

`Anthropic::Client.new` accepts it as `middleware:`, but `Anthropic::AWSClient` has no such argument. Add `request_options: {middleware: send_x_api_key}` to each request instead. The `unless` guard leaves alone any request that doesn't carry the key, such as one redirected to another origin.